`.stream()` is the Anthropic SDK call that streams a Claude Messages API response, keeping the HTTP connection alive with server-sent events. Five SDK languages use a different name for it:

| Language | Streaming call |
|---|---|
| Java | `.createStreaming()` |
| C# | `.CreateStreaming()` |
| Go | `.NewStreaming()` |
| PHP | `->createStream()` |
| Rust | `.create_stream()` |

In Python, for example, the full call is written `client.messages.stream()`.